A product manager fixes a mistake in the release-notes workflow that his whole company installed in Claude, but coworkers still get the old behavior. The workflow is a skill that he published to the organization's library, an option on Team and Enterprise plans.

Once published, a skill is managed by the organization, and the way to update it is to publish again. He opens the skill and clicks "Publish to org" for the new version.

The new version goes through the same review as the first one. In his organization, which requires review, everyone who uses the skill stays on the approved version until the update is approved, so his coworkers receive the fix after approval.